Last week a small code change made a recipe assistant's answers worse, and no one noticed until it had merged. Kwame, who maintains the build pipeline on GitHub, wants proposed changes checked for quality automatically.

The Langfuse plugin for Claude Code supports CI/CD gating, meaning a check placed in the automated build and delivery pipeline. It does this through the `langfuse/experiment-action` GitHub Action, which provides automated quality checks on pull requests. Langfuse is the open-source LLM engineering platform for tracing, prompt management and evaluation, and its experiment gates serve as automated regression checks, which is what Kwame's pipeline was missing. To configure one with the plugin installed, he asks Claude:

"Add a Langfuse experiment gate to my CI pipeline"